# Questions and answers: versions, directories, and Claude Code's project settings files

Claude Code has two project settings files: the shared `.claude/settings.json` and the personal `.claude/settings.local.json`. Where they are read from depends partly on the version and the tool.

**Why might a repository contain two copies of `.claude/settings.local.json`?**
Versions of Claude Code earlier than v2.1.211 saved the file in whichever directory you started from. A copy left in a subdirectory can therefore exist alongside the one at the repository root.

**Is the older copy ignored?**
No. Its rules can still apply, so when a permission rule is missing from the root file, the starting directory is the next place to look.

**Which copy wins when both set `model`?**
The root file. Its value applies for most single-value keys that appear in both files, and `model` is one of them.

**Do project settings follow a session that changes directory?**
Yes, from v2.1.246 onward. The `/cd` command moves a session, and afterward Claude Code reads both `.claude/settings.json` and `.claude/settings.local.json` from the new directory. The local file is still placed by the usual rules, which generally put it at the root of a git repository.

**What decides where the shared file comes from?**
The session's primary working directory. A `.claude/settings.json` committed at the repository root is used when you start Claude Code at that root.

**Where does the Agent SDK look for the local file?**
The Agent SDK's `resolveSettings()` helper reads `.claude/settings.local.json` from the starting directory.